A technician previews what would be copied from an underwriter's Windows PC and sees a size printed for a folder that is not named after any website. He asks why it is included.

The folder is `Local Storage`. On Windows, the `claude-for-msft-365-install` plugin's export groups Claude Office add-in data by signed-in Office account and then by website, and places this folder beside the website folders. Windows localStorage is a single LevelDB database per profile, shared by every origin, so it cannot be filtered down to one add-in. It holds settings, sign-in credentials, the inference config, and the onboarding and terms-accepted flags, so the script copies it whole.

Its size is printed on every run, including the argument-less preview. Where a data policy does not accept it, `Local Storage` can be deleted from the export; everything else is Claude-only.